**Documenting the case where the obvious move fails**

Some situations tempt an agent toward an action that looks right and turns out to be a mistake. A write-up for an agent in anthropics/agent-sdk-workshop records one such situation, contrasting a lazy agent's behavior with that of a well-prompted one and pointing to the place in the data that conceals the signal. The repository's agent README template reserves its last heading for this account and calls it "The edge case to watch".